Every Friday, the developer behind a catering-quote agent opens its saved notes, deletes repeated lines by hand, and rereads old conversations to work out which of two tray prices is current. The agent is built on Claude Managed Agents, which has a feature for this chore: Dreams, in research preview on the Claude API with access by request.

A dream reads two things together: the agent's existing memory store (the notes it wrote while working) and transcripts of past sessions. From them it produces a new, reorganized memory store. Duplicate entries are merged. Stale or contradicted entries are replaced with the latest value, which is the fix that the two tray prices need. New insights found in the transcripts are surfaced as well, so the result can hold patterns that were never in the notes.